**Q: Honestly, our small team has never written down any oncall policy. What does claude-tag-oncall do with a team like us during setup?**

Setup offers you a starting policy doc. In the claude-tag-oncall plugin, a team with nothing written down yet is offered a draft during `oncall-init` that covers severity levels in the team's own words, how incidents are declared, deploy windows, escalation preference and cadences. The draft comes from a bundled template and is written into the team's own doc store, with every default marked "(proposed)" for the team to edit. Once the team accepts it, the doc becomes authoritative through the same import that setup uses for existing runbooks, after which investigations read it first.